A marketing lead at a truck manufacturer tries an automatic labeling tool, and every photo comes back marked "truck." That label is useless to him, because he needs to tell one vehicle from another.

Wedia, a provider of digital asset management (DAM) software, heard the same complaint. CTO Olivier Grenet recalled customers saying, "Great, you're telling me there are trucks in my images. I produce trucks, I'm aware of that. What interests me are the details like models, colors, and positioning."

According to Anthropic's Wedia Group case study, Claude in Wedia's DAM platform describes images with the domain-specific detail that these clients need. For automotive clients, it goes beyond identifying a truck and specifies the model, color, features and positioning of the vehicle in the image.